# Questions about review and feedback in the Claude add-ins for Microsoft 365

These answers draw on Anthropic's announcement of December 16, 2026, about Claude in Outlook, Word and PowerPoint.

**What can I do when an email draft doesn't sound like me?**
Claude for Outlook drafts replies and helps with catching up on unread email. Since the update, you can tell it that a draft misses your writing style, for instance by being too long or too formal, and save the feedback for later drafts.

**How do I check the edits Claude makes in a Word document?**
Anthropic redesigned redlining, the marking of edits as tracked changes, so that Claude's edits are easier to follow. It had legal teams working on contracts especially in mind. All of Claude's tracked changes appear in one place for you to accept or reject. An expanded sidebar puts the edits beside your chat in case you have questions about them.

**Does PwC send PowerPoint work to clients without review?**
No, according to Sanjay Subramanian, Anthropic Alliance Leader and Principal at PwC US: "Every deliverable still gets human review before it reaches a client." Subramanian said PwC teams use Claude for PowerPoint within their everyday Microsoft 365 tools to turn complex analysis into clear stories for clients, while people test the thinking, sharpen the insight and shape the recommendation.

**Has a customer evaluated the PowerPoint changes?**
Bain & Company ran internal evals. Abhirath Sharma, Manager, TSG Product Management at Bain, called the improvement clear and cited gains in visual craft and in basic formatting. Sharma added that Bain's consultants reported notably better understanding of layout and slides nearer to production-ready.